A code reviewer at a drone photography service points to an empty `else` branch. The converter handles five known verbs in Anthropic's records about security control statements, and nobody has decided what happens with a sixth.

The mapping of Compliance API Security posture activities to OCSF 1.6.0 (the Open Cybersecurity Schema Framework) defines the fallback. In an `org_security_control_attestation_updated` activity, any `action` besides `attested`, `changed`, `renewed`, `cleared` or `lapsed` gets `activity_id` `99` (Other) and `type_uid` `300499`. In that case, `activity_name` is set to the `action` value.

```python
IDS = {"attested": 1, "changed": 3, "renewed": 3, "cleared": 4, "lapsed": 11}
action = activity["action"]
activity_id = IDS.get(action, 99)
event["activity_id"] = activity_id
event["type_uid"] = 3004 * 100 + activity_id
if activity_id == 99:
    event["activity_name"] = action
```

With this Python, an unlisted verb still produces an event that records its name.